**Service Accounts endpoints in the Claude API**

The Service Accounts endpoints belong to the beta organization part of the Claude API reference, and all of them sit under the base path `/v1/organizations/service_accounts`. Five operations act on service accounts themselves: create, list, get, update and archive. Three more handle the workspaces attached to a given service account: add a workspace, list the workspaces and remove a workspace. That makes eight endpoints in total. Each one requires an OAuth access token with the `org:admin` scope and does not accept Admin API keys.